"Claude Models on Google Cloud (Anthropic managed)" is the name of the offering through which the Claude Platform is available on Google Cloud. Anthropic's page for its November 17, 2026 webinar with Google Cloud states, "The full Claude Platform is now on Google Cloud." That page also identifies the operator: although customers reach the offering from their Google Cloud account, Anthropic is the company that operates the platform.